**Q: Our trial enrolls two distinct groups of patients. My plan is to put the shared criteria first and then each group's own. Does that match the NIH/FDA template in the clinical-trial-protocol skill?**

That matches. For trials with more than one study population, the NIH/FDA protocol template bundled with the clinical-trial-protocol skill in Anthropic's anthropics/healthcare repository asks authors to define the common inclusion and exclusion criteria first, followed by the specific inclusion and exclusion criteria for each subpopulation. With two groups, that means one shared set that applies to everyone, then a set particular to the first group and a set particular to the second. The guideline covers both inclusion criteria (Section 5.1) and exclusion criteria (Section 5.2).